"Can we switch the no-retention option on for every dealership now and sort out who qualifies next month?" asks the founder of a car-dealership chat service built on Claude Platform.

On the models that Anthropic's check covers, the answer is no. Zero data retention (ZDR) for end customers, here the dealerships, depends on an eligibility check that applies only to certain models. For those models, the service finishes the check before it offers a dealership ZDR, unless Anthropic gave it a later date for a specific model. A dealership is eligible when it has a direct agreement with the service and meets Anthropic's eligibility criteria. Any dealership that falls short must be served with standard data retention on the covered models. The team should confirm which of its models the check covers, screen the dealerships, and make the offer only afterward.